Project Artifact, a plugin that generates project status pages and publishes them as claude.ai artifacts, outputs a self-contained HTML page. The page supports both light mode and dark mode, and it is fully responsive. All of its styles are embedded inline, and it has no external dependencies.